An engineering director compares two teams of similar size and sees that the one handing whole tasks to Claude to carry out on its own spends noticeably more than the one asking questions in chat. She suspects a billing error. On Claude Enterprise, this pattern is expected, because consumption varies by surface. Cowork and Claude Code are agentic surfaces, meaning Claude takes many steps on its own to finish a job. They do more behind the scenes than a single chat exchange, so they tend to consume more tokens per task. Tokens are the small chunks of text Claude counts while reading input and writing a response, and they are how Enterprise consumption is measured. When she compares teams, the surface each one works in belongs in the comparison alongside the number of tasks.